**Who signs off on a CODEOWNERS edit?**

Before reorganizing teams, an engineering manager named Hiro asks how many people must approve the change to `CODEOWNERS`. Under Claude Approvals, that file is a protected file, one that controls how pull requests are reviewed, and the answer depends on the rules in `.claude/approvals.yml`.

A rule covers a file when its `paths` match the file, its `mode` is `enforce`, and it has a `verdict`. If a rule covers the protected file, a change needs at least one person with write access. If no rule covers it, the change can need one person, or nobody. A pull request that changes a policy or classifier file in observe mode, where the check shows what the rules would decide, can need one person.

The person that Approvals asks for can be the pull request's author. To require someone else, Hiro adds `"!pr/authors"` to the rule's `seats` set.